The comps-analysis skill, part of the Market Researcher agent plugin in Anthropic's anthropics/financial-services repository, tells Claude to begin a comparable company analysis spreadsheet with a three-row header block:

```
Row 1: [ANALYSIS TITLE] - COMPARABLE COMPANY ANALYSIS
Row 2: [List of Companies with Tickers] • [Company 1 (TICK1)] • [Company 2 (TICK2)] • [Company 3 (TICK3)]
Row 3: As of [Period] | All figures in [USD Millions/Billions] except per-share amounts and ratios
```

According to the skill, these rows establish context at once, so a person opening the file knows what it is, when it was created and how to interpret the numbers.